**Q: For huge recordings, doesn't the Zoom plugin's S3 sample upload the parts one at a time?**

It uploads them concurrently. For very large files, the Recording Download Pipeline example in the Zoom plugin (anthropics/knowledge-work-plugins) uses a chunked S3 upload through the `Upload` class from `@aws-sdk/lib-storage`. The option `queueSize: 4` sets the concurrent part uploads, and `partSize: 10 * 1024 * 1024` makes each part 10 MB. A listener on the `httpUploadProgress` event logs bytes loaded against the total. In the code, `s3` is the `S3Client` and `stream` is the recording data.

```javascript
const upload = new Upload({
  client: s3,
  params: {
    Bucket: 'your-bucket',
    Key: key,
    Body: stream
  },
  queueSize: 4,              // Concurrent part uploads
  partSize: 10 * 1024 * 1024 // 10MB parts
});

upload.on('httpUploadProgress', (progress) => {
  console.log(`Upload progress: ${progress.loaded}/${progress.total}`);
});

await upload.done();
```